An illustrator helping with a game demo for the anthropics/claude-code-playground repository has pulled in another company's logo, a sound pack found online, and a README sentence naming a third-party product. He wants to know which of these can stay.

The repository's pre-flight checklist, `_template/PREFLIGHT.md`, sets the conditions. Third-party names, logos, assets, datasets and trademarks may be used only with permission or in a clearly nominative way, that is, simply to refer to the thing itself. Every third-party product named in the entry needs its line in the README's Third-party notices section. Assets must be the repository owners' own or openly licensed, with attribution where required.

He drops the logo, which was decorative and used without permission. He keeps the sound pack after confirming its open license and adding the attribution it requires. The named product gets its line under Third-party notices.